An incident responder, Malik, has a feeling that his team's backlog of tickets no longer matches the pace of attackers. He would like to hear someone lay out what has shifted and which decisions still belong to people.

JJ Englert from Tenex addresses this in the Cyber 101 virtual workshop that Anthropic holds with its partner Tenex. His part, titled "Where the frontier is," walks through what changed during the year in three points. The first is why an exploit that used to take weeks can now take an hour. The second is why defense has to be a loop and not a queue. The third is where a security team's judgment still matters most. For Malik, the second point speaks to his backlog and the third to his question about human decisions.